Pasting a whole request body into a fallback entry doesn't work on the Claude API, because some fields can be set only on the request itself. The server-side fallback beta, which retries refusals on the models in `fallbacks`, rejects such an entry with a 400 error starting `fallbacks.{index}: '{field}' is not a supported field`. Delete the named field from the entry. What may remain is `thinking`, `speed`, `output_config`, `max_tokens` and `model`.